**Q: First time writing an announcement for my team's Slack. Any guidance on how formal to sound and how to lay it out?**

The slack-messaging skill from the partner-built Slack plugin in the anthropics/knowledge-work-plugins repository addresses both points. On tone, it says to match the channel, giving the example that `#general` is usually more formal than `#random`. The word "usually" makes this a tendency rather than a fixed rule. On layout, it asks for a clear three-part structure for announcements: context, key info, then call to action. The skill also says that an announcement belongs in the channel itself rather than in a thread.